**Q: New to this. When a user asks something that needs an outside service, what path does it take with MCP, and where does the answer end up?**

In the Model Context Protocol (MCP) request-response flow, the path starts with the user's query, runs through an MCP client to the external service, and then returns to Claude. The MCP client is the component that communicates with MCP servers and consumes the tools, resources, and prompts they expose, so it is the link between the query and the outside service. The result's destination in this flow is Claude. Claude Academy's course "Introduction to Model Context Protocol" walks through this complete flow from query to external service and back.